Sixty seconds is all the patience that a ski resort's smoke test has. After an engineer selects the company's bucket for a workspace that never had one, the test sends a few snow-report requests to Claude, sleeps for a minute, finds the bucket empty, and fails.

The timeout is too short for customer-owned storage, the part of Enterprise Frontier Safeguards (EFS, in beta) that keeps Sealed Safety Data (encrypted prompts, responses, and model reasoning) in a bucket in the customer's own cloud account. A new workspace, or one with no bucket, usually starts using customer-owned storage within 10 minutes, but it can take longer.

The first object isn't the finish line either. Once the first new object arrives in the bucket, wait 10 more minutes. The engineer rewrites the test to watch for that first object without a hard 10-minute cutoff, then pause another 10 minutes before reporting success.